An operations engineer asks Claude to scaffold the service that gives each employee personal settings in the Claude for Office add-in, without saying where those settings are stored. She is running `/claude-for-msft-365-install:bootstrap`, the command for building the add-in's bootstrap endpoint, an HTTPS handler that returns per-user JSON.

The command tells Claude to treat user lookup as the customer's business logic. Claude is to leave a clear marker where the real work goes:

```
// TODO: look up config for oid
```

Here `oid` is the user's stable object ID from the validated Entra token. The data might be in DynamoDB, Postgres, a YAML file or whatever else the company has, so the instruction is "Don't guess; ask what their source of truth is." The engineer should expect that question.